**Where does extra commentary go when my tool returns search results?**

*My knowledge base tool for the Claude API returns `search_result` blocks. I want to pass along a short note too, but a loose text block in the tool result gets rejected. Workaround?*

Nest the note inside a search result. Each `search_result` block has a `content` array of text blocks, so add the supporting text there as one more block. The `tool_result` then holds nothing but search results, which is what validation requires. Text placed this way becomes citable as well, like the rest of that result's content.

```json
{
  "type": "search_result",
  "source": "https://docs.company.com/guide",
  "title": "User Guide",
  "content": [
    { "type": "text", "text": "Retrieved passage..." },
    { "type": "text", "text": "Supporting note..." }
  ],
  "citations": { "enabled": true }
}
```